**Q: Some requests in my Claude batch came back as `"errored"`. I've been resending all of them unchanged. Is that right?**

Only for some of them. In the Message Batches API, look at the API error's type first. The Python SDK nests it at `result.result.error.error`, with `error` appearing twice:

```python
for result in client.messages.batches.results(message_batch.id):
    if result.result.type == "errored":
        api_error = result.result.error.error
        if api_error.type == "invalid_request_error":
            print(f"[{result.custom_id}] Validation error - fix request and retry")
        else:
            print(f"[{result.custom_id}] Server error - safe to retry")
```

Here `client` is `anthropic.Anthropic()` and `message_batch` is your created batch. A type of `"invalid_request_error"` means validation failed, so the request needs correcting before another attempt. Any other type is a server error, and those are safe to retry.